Producing a LinkedIn post can involve finding what performs in a niche, writing in one's own voice, adding an image or video, choosing a time, and checking the results. Taplio says Claude can handle each of these steps once it has the tools from the Taplio plugin. By Taplio's account, the drafts are based on the user's profile and preferences, posts are queued for the user's best times, and analytics come back as plain answers "instead of another dashboard to decode."